**Triage options in the vulnerability detection cookbook?**

*Which tools does the triage pass get? Python Agent SDK.*

It gets `Read` and `Grep`, and `Bash` is disallowed. The Claude Cookbook vulnerability detection agent (April 22, 2026) configures triage like this:

```python
triage_options = ClaudeAgentOptions(
    model=MODEL_NAME,
    cwd=str(TARGET_DIR),
    system_prompt={"type": "preset", "preset": "claude_code", "append": ENGAGEMENT_CONTEXT},
    allowed_tools=["Read", "Grep"],
    disallowed_tools=["Bash"],
)
```

`MODEL_NAME` is `"claude-opus-4-7"`, and `TARGET_DIR` is the directory holding the code under review, so the agent re-reads the target files itself. The `claude_code` preset keeps Claude Code's default system prompt. `ENGAGEMENT_CONTEXT` is appended to it and records the ground rules: authorized by the code owner, isolated read-only sandbox, findings headed for responsible disclosure. Those three claims must stay true for any real target.